`ncrs` is the tab of the claude-for-manufacturing consolidated dataset where an NCR (nonconformance report) export lands. It holds NCR ID, found at, description verbatim, status and customer, and joins on production work order, part and lot. The NCR-to-work-order check runs here: it compares the NCR's part with the part the ERP holds for the cited work order, and the NCR's date with that work order's first recorded output. The `ncr-writeup` and `root-cause-capa` skills still read the raw export for the record as written.